**When a memory pause takes effect**

A memory pause, made by turning off **Use memory in sessions** in Claude Desktop on third-party (3P), reaches sessions that are already open according to the app version. In 19.9903.0 and later, it counts from the next message in every task and Chat conversation on the device. In 20.24353.0 or later, it also counts in a turn that is under way, except in a command or upload Claude had already begun. Before 19.9903.0, sessions started while memory was on can still read and save notes.